Lead capture popups and signup forms need designing, and A/B tests for ecommerce and SaaS businesses need planning. Poptin offers skills for both tasks in a plugin on the Claude marketplace named Email Marketing Skills - Automations.app. A SaaS company, for instance, could have it design a signup form and then plan an A/B test.